Nothing on your side has to accept unauthenticated traffic for an agent in Claude Managed Agents to trigger a host-executed custom tool. Tool requests come down a stream that your process opened, and results go up through calls that your process makes. One Anthropic API key authenticates both directions: the SSE stream carrying `agent.custom_tool_use` and the `events.send()` call carrying `user.custom_tool_result`. With no public endpoint in the design, the orchestrator that runs the tools plays the client role rather than the server role.